Funnel, a marketing analytics plugin in the Claude marketplace, has three workspace tools among the 24 tools in its listing:

- `list_workspaces`
- `load_workspace`
- `get_workspace_context`

Each name contains the word workspace or workspaces, paired with a different verb: list, load and get. None of the three uses the `measurement_` prefix that 13 of Funnel's other tools carry.